How deep should the reasoning go when a sports-league scheduler stops using a token count? Its developer reasons that the old 10,000-token allowance on Claude Sonnet 4.6 felt generous, so the new setting must be whichever level sounds generous.

That conversion is the step to skip. The old allowance was `budget_tokens` under extended thinking. Adaptive thinking on the Claude API sets depth with `output_config.effort`, and a budget should not be translated into an effort level. The starting point is the recommended effort level for the model being called. From there the developer compares levels on his own evaluations, such as past seasons' fixture requests with known good schedules, and keeps the level that those results support.

The level is set like this in Python, with `"high"` standing in for the chosen value:

```python
thinking={"type": "adaptive"},
output_config={"effort": "high"},
```